**Confirming which model answered an eval request**

A provider fallback or a capacity reroute can cause a request to be served by a model other than the one an eval asked for. An eval harness using the Claude API should treat such an attempt as a loud failure, tolerating only the documented case in which an alias resolves to its snapshot. The request cannot reveal the substitution, so the check looks at what came back. Inspect one smoke case first, then add an assertion to all calls on the response's `model` value.